# Lecture Notes: The Arithmetic of Prompt Caching on Claude Opus 4.5

Prompt caching has two prices. Writing tokens into the cache costs more than ordinary input, and reading them back costs less. For Claude Opus 4.5, per million tokens (MTok):

| Operation | Price |
| :-- | :-- |
| Base input | $5 |
| 5-minute cache write | $6.25 |
| 1-hour cache write | $10 |
| Cache read | $0.50 |

Take a 100,000-token style manual that accompanies ten requests. Sent uncached, it costs $0.50 each time, or $5.00. One 5-minute write ($0.625) followed by nine reads ($0.05 each) totals $1.075. With a 1-hour write ($1.00), the total is $1.45. Both cached totals assume that all nine later requests are cache reads. A prompt that is written and never read costs more than sending it plainly. The model's other discount is the Batch API, at 50% off input and output.

The read rate is 10% of base input here, but that share varies by model. It is 5% on Claude Opus 5.6, Opus 5.5, Sonnet 5.6 and Sonnet 5.5, and 2.5% on Claude Fable 5.2, Mythos 5.2, Fable 5.1 and Mythos 5.1.

Combining shares with base prices gives a result worth checking by hand. Claude Fable 5.2 ($8 input / $40 output) is the only current model priced above Claude Opus 4.5 ($5 / $25), yet 2.5% of $8 is $0.20, below the $0.50 read on Claude Opus 4.5. Claude Opus 5.6 ($4 / $20) also works out to $0.20, and Claude Sonnet 5.6 ($2 / $10) to $0.10. Claude Haiku 5.5 has the lowest base price, starting from $0.10 / $0.50.